**Q: We don't want API keys floating around for Claude in Microsoft Foundry. Can I tie access to our company logins instead?**

Yes, use Microsoft Entra ID authentication. Claude in Microsoft Foundry accepts either API keys or Entra ID tokens, and the token route lets you govern access through Azure role-based access control (RBAC) and plug into the identity management your organization already runs.

Setup takes three steps. First, turn on Entra ID authentication for the Foundry resource, which is the container that holds your security and billing configuration. Second, get an access token from Entra ID. Third, send that token with each request in this header:

```text
Authorization: Bearer {TOKEN}
```

The endpoint format is the same as with API keys: `https://{resource}.services.ai.azure.com/anthropic/v1/*`, where `{resource}` is your resource name.